Adding a call to existing code and creating a brand-new symbol are different changes, and a call tree in an html-plan page tells them apart. Both rows carry the `+` mark, but only the new symbol is wrapped in double asterisks. After the call comes the location, `@ path:line`, optionally followed by `--` and a single clause of explanation. Leaving an empty line begins the tree of another entrypoint. These conventions belong to the `doc-calls` block of html-plan, a plugin in Anthropic's claude-plugins-community repository.

```
~ <Composer/>               @ web/src/composer/Composer.tsx:41
+   <**SendLaterMenu**/>    @ web/src/composer/SendLaterMenu.tsx:12
?   trackScheduled()        @ web/src/metrics.ts:14   -- proposed; strike it if not wanted
```